When the agent can open files on `Z:\` with its file tools but its shell commands cannot get to the same drive, timing is one cause to check. Claude Desktop on third-party (3P) on Windows behaves this way if the network drive was unreachable at the moment the sandbox VM started, or was mapped later. The workaround is to put copies of the relevant files in a local folder and run the script or build there.